The builder of a sailing passage planner on `claude-sonnet-5-6` opens his saved history at the position a Claude API 400 gave him and finds no thinking block there. The error reads "The block is bound to a different conversation", meaning content before a thinking block changed.

His array and the error count differently. The error treats a `role: "system"` message, or a second message in a row with the same role, as part of the message before it. The position it reports can therefore be lower than the real index in `messages`. His app inserts weather updates as system messages, which explains the gap. With such a history, manual cleanup means removing every `thinking` and `redacted_thinking` block.

The `path` of an `input_transformations` entry counts each message separately. That response array lists dropped blocks when he sends `prefix_mismatch_behavior: "drop_block"` with the beta header `thinking-binding-controls-2026-08-01`.